**Q: How many steps sit between my redirect and the customer's final click in Linked billing?**

Up to four screens on Anthropic's approval page for Linked billing (beta, part of Claude Platform OAuth). All of them show your app's name and a **Cancel** button.

1. **Select an organization:** the person picks the Claude organization to link. This is skipped if they belong to only one Claude Platform organization.
2. **How it works:** they read that the organization pays for this usage at its own rates, then click **Continue**.
3. **Set a monthly spend limit:** they enter your app's spend cap or continue without a limit.
4. **The last screen:** they review what your app can do, cap included, and click **Link and authorize**.